**Copy it over, or renew it everywhere?**

Some multi-host Docker Compose deployments of a Claude Enterprise MCP tunnel copy a fresh certificate from one machine to the others roughly every 60 days. Others renew on every machine separately. The first pattern applies when the setup component issued the server certificate, since the host that was set up first is then the only one that renews. The second applies when the certificate is one that you issue. What decides the matter is the certificate's issuer.